`compact-2026-01-12` unlocks threshold compaction for Claude Messages API requests. Threshold compaction is a beta feature in which the API summarizes older context on its own, inside an ordinary request, once input tokens reach a trigger (150,000 by default). A request that uses the feature needs this header. The requirement follows from the role of beta headers in general: they give access to experimental features and new model capabilities before those become part of the standard API.